A heart rate outside [20, 300] bpm, a systolic BP outside [40, 300] mmHg, a diastolic BP outside [20, 200] mmHg, an SpO2 outside [40, 100] %, or a temperature outside [30, 45] °C or [86, 113] °F is almost certainly a unit or transcription error and gets flagged while being kept. These intervals are not normal ranges. They are the fallback sanity bounds for vital signs that Anthropic's clinical-note-extract skill (anthropics/healthcare repository) applies when a schema supplies no `range`.